`AnthropicBedrockClient`, in the C# namespace `Anthropic.Bedrock`, calls Claude on Amazon Bedrock (`bedrock-runtime`). It is built from `await AnthropicBedrockCredentialsHelper.FromEnv()`, with `?? throw` covering the case where AWS credentials aren't configured. A `global.` model prefix turns on global cross-region inference.

```csharp
using Anthropic.Bedrock;
using Anthropic.Models.Messages;

AnthropicBedrockClient client = new(
    await AnthropicBedrockCredentialsHelper.FromEnv()
    ?? throw new InvalidOperationException("AWS credentials not configured.")
);

var response = await client.Messages.Create(new MessageCreateParams
{
    Model = "global.anthropic.claude-opus-4-6-v1",
    MaxTokens = 256,
    Messages = [new() { Role = Role.User, Content = "Hello, world" }],
});
```

Claude Opus 4.6 doesn't support the latest SDK's default API version, `2026-10-21`, on Bedrock and can return a 400 error, so pin an earlier SDK version.